Late on a Thursday, a backend engineer at a logistics firm gets a list of security problems in the branch she is working on. She would rather repair them now, while the code is fresh in her mind, than file tickets for later. The list came from Claude Code's `/security-review` command, and the same session can carry out the repairs: once the issues are identified, she can ask Claude Code to implement a fix for each one. Anthropic says this keeps security reviews in the inner development loop, the cycle of writing and checking code that a developer goes through before committing, and catches issues early, when they are easiest to fix. The command reports the problems, and the fixes come when she asks for them.